Anthropic's cowork-plugin-customizer skill includes a closing note that Claude adds only when two conditions both hold: no knowledge MCPs (company-internal chat, document or email sources) were available in Phase 1, and the user had to answer at least one question manually. The note goes at the end of the summary and reads:

> By the way, connecting sources like Slack or Microsoft Teams would let me find answers automatically next time you customize a plugin.